**Q: If I hit Apply Changes in Claude Desktop's third-party configuration window, that pushes the settings out to everyone in my company, right?**

No. **Apply Changes** writes the configuration to the current device only and relaunches Claude Desktop into it. That is the single-machine setup path, meant for evaluation and pilots of Claude Desktop on 3P (third-party inference).

For a fleet, use the **Export** menu in the same in-app configuration window. It generates deployment artifacts, such as a `.mobileconfig` profile for macOS, a `.reg` policy file for Windows, or a JSON config. You then distribute what you exported with MDM (mobile device management) or with a bootstrap server, which supplies the configuration to the app.